**Windows handling of literal paths and UNC patterns in srt**

On Windows, Anthropic Sandbox Runtime (srt) has two special cases for filesystem entries. A path marked with `"literal": true` that holds `*` or `?` is skipped, because those characters cannot be part of a name on Windows. A UNC pattern is read as a pattern only and never also as the path it spells, since finding out what exists would mean asking the share.